Marguerite runs a small financial advisory practice and keeps her client records in Wealthbox CRM. Her week is split among setting up new clients, chasing service requests, writing up why she recommended what she did, and getting ready for meetings. She wants to know whether Claude has anything built for that kind of work.

The Claude marketplace on claude.com lists a plugin named Wealthbox, which provides advisor workflows for Wealthbox CRM. It covers five areas: onboarding data orchestration, client service request tracking, recommendation and suitability records, client meeting preparation, and identifying clients affected by external changes. The first four line up with the chores that fill Marguerite's week, and the fifth adds a way to find clients touched by outside events. The listing has an "Add to Claude" link for adding the plugin.